`cited_text`, `title` and `url` are fields of the citations that the Claude API's web search tool attaches to an answer. They hold an excerpt of the cited content (up to 150 characters), the source's title and the source's address. None of the three counts toward input token usage or output token usage. They belong to citation objects of type `web_search_result_location`, and citations are always enabled for web search.